**A teammate says a block that covers only a few paths, in a Bundle attached somewhere else, can't affect my new Claude Tag credential. Is that right?**

It isn't. In the Claude Tag API (beta, Claude Enterprise organizations only), a credential request fails with `credential_host_restricted` (`400`) when a domain entry blocks one of the credential's hosts or its token endpoint, or holds those requests for approval. The entry can sit in any Bundle of the organization, including one that's attached somewhere else. It counts even when it blocks only some methods or paths. The message calls the domain entry a "network rule":

```text
{allowed_hosts or auth.token_endpoint}: a network rule of the organization blocks requests to a host, or holds them for approval
```